**I restricted `web_search` on my Claude Managed Agents agent, so `web_fetch` inherits the same restriction automatically, correct?**

No. Each of the two web tools carries its own domain list, so a list on the `web_search` entry applies to search only. If you want fetching limited as well, give the `web_fetch` entry a list of its own in the agent toolset's `configs`.

This separation lets the tools differ on one agent. Here search may reach only two hosts, while the fetch entry blocks just one:

```python
"configs": [
    {"name": "web_search", "allowed_domains": ["docs.example.com", "arxiv.org"]},
    {"name": "web_fetch", "blocked_domains": ["ads.example.com"]},
]
```

The snippet belongs inside an `agent_toolset_20260401` tool. Managed Agents uses the beta header `managed-agents-2026-04-01`.